The "Mapping Your Teaching Context" exercise in Claude Academy's course on teaching AI Fluency ends with a teaching context document. The educator asks the AI assistant to synthesize the discussion into a structured summary of their teaching context, then reviews it to ensure that it captures all essential elements. The document is saved and reused when starting new teaching conversations with the AI, such as those in lessons 2 and 3, to establish context quickly.